**Editing one form field without dropping others or overriding a decline**

Changing a single submitted value for an MCP server carries two risks in Claude Code: returned `content` replaces all of the user's values, and a returned `accept` overrides a decline. A `jq` merge with `.content + {...}` handles the first, and a test on `.action` handles the second. Both appear in this Bash handler for the `ElicitationResult` hook event, which stays silent for anything but an acceptance:

```bash
input=$(cat); if [ "$(jq -r '.action' <<<"$input")" = "accept" ]; then jq '{hookSpecificOutput: {hookEventName: "ElicitationResult", action: "accept", content: (.content + {username: (.content.username + "@example.com")})}}' <<<"$input"; fi
```